**How do I make `/code-review` look at something besides the branch I'm on?**

Give it a target. In Claude Code, the target goes last, after the effort level and any flags, and Claude receives that text as the thing to review. Four kinds of target work: a pull request number, a branch name, a file path, or a Git revision range. This example sets `high` effort, adds `--fix`, and reviews a directory:

```text
/code-review high --fix src/auth
```

One exception applies. When you use `ultra`, Claude Code interprets the target text differently, so don't assume these rules carry over to an `ultra` review.